**If I pick one of the older, well-established Claude models, can I drop the beta header for multiagent sessions?**

No. Multiagent orchestration in Claude Managed Agents, where one agent coordinates others within a session, is in beta on every model, so model choice doesn't change the requirement. The beta header value it requires is:

```text
managed-agents-2026-04-01
```

The feature is offered in beta on four platforms: the Claude API, Claude Platform on AWS, Claude Models on Google Cloud (Anthropic managed), and Amazon Bedrock. Bedrock has a narrower version, in which the agent's `multiagent` block accepts only the `coordinator` type, and neither the `multiagent_20261001` type nor advisor models are available.